# Questions about reconfiguring a live session in the Python Agent SDK

**Which part of the SDK lets me change settings while a conversation is running?**
`ClaudeSDKClient` does. This class sustains one conversation session over multiple exchanges, mirroring the client object that the TypeScript SDK's `query()` function creates internally. You build it with an optional `ClaudeAgentOptions` and an optional `Transport`, and everything past the constructor is an async method.

**Can I switch models without starting over?**
Yes. `set_model(model)` changes the model for the current session, and `set_model(None)` goes back to Claude Code's default model. Watch the permission mode when you do this: if the session is in `auto` mode and the new model lacks support for auto mode, the session moves to `default` mode.

**How do I change the permission mode on purpose?**
Call `set_permission_mode(mode)`, which applies to the current session:

```python
async def reconfigure(client, server_name):
    await client.set_permission_mode("acceptEdits")
    await client.set_model(None)
    print(await client.get_mcp_status())
    await client.reconnect_mcp_server(server_name)
```

**How can I tell what state my MCP servers are in?**
`get_mcp_status()` reports on all configured MCP (Model Context Protocol) servers and returns the result as an `McpStatusResponse`.

**One server failed. Do I need a new client?**
Try `reconnect_mcp_server(server_name)` on the existing one. It retries the connection to a server that either failed or was disconnected.

**Can I turn a server off partway through?**
`toggle_mcp_server(server_name, enabled)` does that: pass `False` to disable the server or `True` to enable it. For stdio, SSE and HTTP servers, disabling takes the server's tools away and also saves your choice for the project, so the effect is more than a change to the current session.